**Worked Example: Teaching a Claude Sentiment Prompt About Sarcasm**

The task is to have Claude label a tweet as "Positive" or "Negative". A first version of the prompt contains the instruction and the tweet:

```
Classify this tweet as "Positive" or "Negative".

<input_tweet>
Yeah, sure, that was the best movie I've seen since 'Plan 9 from Outer Space'
</input_tweet>
```

This tweet is a corner case. On the surface it reads as praise, but *Plan 9 from Outer Space* is famously one of the worst movies ever made. The tweet is sarcastic, and its correct label is "Negative".

The improved prompt makes three additions: a clear positive example, a sarcastic example, and context explaining why sarcasm needs careful treatment.

```
Classify this tweet as "Positive" or "Negative".

<input_tweet>
Yeah, sure, that was the best movie I've seen since 'Plan 9 from Outer Space'
</input_tweet>

Here is an example input with an ideal response.
<sample_input>
Great game tonight!
</sample_input>
<ideal_output>
Positive
</ideal_output>

Here is another example input with an ideal response. Treat sarcasm
carefully, because a sarcastic tweet sounds positive but is negative.
<sample_input>
Oh yeah, I really needed a flight delay tonight! Excellent!
</sample_input>
<ideal_output>
Negative
</ideal_output>
```

Two structural choices in this version apply to any Claude prompt that contains examples. First, XML tags mark each part: `<sample_input>` wraps the example input and `<ideal_output>` wraps the example response. Examples should always be structured this way so that it is clear to Claude what each piece of text represents. Second, each pair has an explicit introduction, "Here is an example input with an ideal response", which states what is being shown.

The two examples do different jobs. "Great game tonight!" shows the straightforward case, while the flight delay tweet shows enthusiastic wording, including the word "Excellent!", paired with a "Negative" label.